An instructor at a coding bootcamp is planning a Python workshop on condensing contracts with Claude. He has no realistic contract to hand out, and he would also like students to try files of their own afterward.

The Claude Cookbook guide "Summarization with Claude" (August 7, 2024) already has a sample legal document: a publicly available Sublease Agreement sourced from the sec.gov website. The code points to it with one variable:

```python
pdf_path = "data/Sample Sublease Agreement.pdf"
```

The class can run the guide against that agreement first. To test a different PDF, a student imports the file into the directory and changes `pdf_path` to the new file's path. The guide's data preparation functions, which extract the text with `pypdf` and clean it, then work on the student's document in place of the sublease.